**Q: I've been poking at Georgia's Medicaid portal for the anthropics/healthcare fraud-detection skill and can't find a direct document link to hand to curl. What's going on?**

Georgia is one of the postback-portal states. The skill's REFERENCE-DATA.md groups GA, NJ, CT, WI, KS, DE and DC together as sites that serve Medicaid policy through ASP.NET/DNN postback portals, where document IDs are hidden behind `__doPostBack` calls or dropdown menus. For these, the document says to use a browser through `claude-in-chrome`, with `form_input` plus a click, instead of curl. It also notes that the document IDs on these portals rotate, so an ID recorded in the state's config can later become outdated.